Hand-written JSON is not needed to give a Claude Managed Agents session (beta) its first instruction from a shell. The message can be written as YAML, with a top-level `events` list containing a `user.message` entry and its text content:

```yaml
events:
  - type: user.message
    content:
      - type: text
        text: Summarize the repo README
```

Supplied on stdin, for instance between `<<'YAML'` and `YAML` in a heredoc, this body is accepted by `ant beta:sessions:events send --session-id "$SID"` in Anthropic's `ant` CLI, where `SID` holds the session ID.